After a colleague edited the query, the same geologist began appearing nine times in a mining company's Claude Enterprise spending table, which used to list each person once.

The edit added `time_bucket_width="1d"` to a Usage and Cost Analytics API cost query grouped by actor. That parameter changes the shape of the result. With it, a member has one row for every day with usage, and each row's `starting_at` gives the date. Without it, there is a single row per member, ordered highest spend first by default.

For a one-line-per-person table, drop the parameter in the Python SDK call:

```python
import anthropic

client = anthropic.Anthropic()

cost_rows = client.beta.organization.analytics.cost.list(
    starting_at="2026-06-01T00:00:00Z",
    actor_types=["user_actor"],
    group_by=["actor"],
    limit=1000,
)
```

Daily rows suit trend work such as comparing weeks. Either form needs `read:analytics` on the Admin API key and a pass through every page.